Ruth trains new hires at a web agency. Her onboarding notes say that changing the model inside a session is temporary and that pressing `d` makes it permanent, yet trainees report that their changes stick anyway.

Her notes describe an older range of Claude Code releases. In v2.1.144 through v2.1.152, `/model` applied to the current session only, and pressing `d` in the model picker saved a default.

Current behavior is the reverse. `/model` saves the choice as the default for new sessions by writing the `model` field in user settings, whether the user presses `Enter` in the picker or types `/model <name>` directly. A switch for the current session only is made by opening the picker with `/model` and pressing `s` on the model's row. Ruth should update the notes, keeping the `d` instruction only for anyone still running v2.1.144 through v2.1.152.